Organization search is one of the capabilities of the Candid connector, a beta integration for paid Claude plans. With it, Claude finds nonprofits and foundations in Candid's data by name, mission, location, work area, transparency seal, or leadership demographics. The leadership demographics it covers are women, BIPOC, LGBTQ+, and people with disabilities. A transparency seal is Candid's Platinum, Gold, Silver, or Bronze marker, which reflects the information available about an organization.